**Case study: the load-test cap that stayed behind**

During a load test, a team capped a staging workspace on the Claude Opus 5.5 rate limit group, which also covers Claude Opus 5.6. It stored two overrides through the Claude Rate Limits API: 1,000 requests per minute and 500,000 input tokens per minute. Afterward it wanted 2,000 requests per minute and the organization's own token limit.

The first attempt sent only the `requests_per_minute` entry, on the assumption that an unmentioned type would reset. The token cap survived, because an update leaves unnamed limiter types at their current values. Returning to the organization's value takes an explicit `null`, written `None` in the Python SDK. Setting and clearing fit in one call, made with Admin API credentials:

```python
import anthropic

client = anthropic.Anthropic()

entry = client.organization.workspaces.rate_limits.update(
    "rlt_01NwFawrTvAijwqn8AjKVBPS",
    workspace_id="wrkspc_01JwQvzr7rXLA5AGx3HKfFUJ",
    limits=[
        {"type": "requests_per_minute", "value": 2000},
        {"type": "input_tokens_per_minute", "value": None},
    ],
)

for limit in entry.limits:
    print(f"{limit.type}: {limit.value}")
```

The rate limit ID is the positional argument; `workspace_id` and `limits` are passed by keyword. The loop printed one line, `requests_per_minute: 2000`, since the response reports only the overrides that remain. That limit carried `org_limit` 4000 and source `workspace`. Clearing both types would have printed nothing. Had the token override already been gone, its `null` would have changed nothing.

The team then allowed for two delays. A list request sent immediately might not have shown the change, so they trusted the update's response, which includes it. Enforcement moves over within about an hour, and the old cap kept applying until it did. This update call is unavailable on Claude Platform on AWS.